Certain credentials are changed in claude.ai, and the Claude API treats those credentials as read-only. The beta reference documents an HTTP 400 error for this case, telling the caller that the credential is read-only. That error carries the code `credential_read_only`, and the `details` that accompany it follow the type `BetaCredentialReadOnlyErrorDetails`.